**Content Credentials on files from Claude's code execution sandbox**

C2PA Content Credentials are signed manifests embedded in a media file's metadata. On the Claude API, they are attached to supported image, video, and audio files that Claude produces with the code execution tool, the feature that runs commands and edits files in a sandboxed container. The credential is present when the file is downloaded through the Files API. Developers do nothing to enable it: requests and response handling stay as they were.

The manifest is cryptographically signed. It names Anthropic as the issuer, includes a timestamp, and records this action description: "Claude provided this file at the request of a user and may have created or modified the file contents." Details about the developer, the organization, or the request are absent from it.

Coverage follows file format. Supported formats include the image types PNG, JPEG, GIF, WebP, TIFF, HEIC, AVIF, and SVG, the video types MP4 and MOV, and the audio types MP3, WAV, FLAC, and M4A. Text files, PDFs, and office documents go unsigned because they are not supported formats for signing. Uploaded files are stored exactly as supplied, and any Content Credentials they already carried are kept.

Any C2PA-compatible tool can verify a credential, and the open-source c2patool command-line utility is one option. A negative result has limited meaning. Re-encoding, converting to another format, taking a screenshot, or passing the file through a metadata-stripping tool removes the credential. A chart without one may therefore still have been produced with Claude.